A server whose only work is calling cloud APIs is almost certainly better built as a remote HTTP server, because packaging costs effort that a plain URL would avoid; the build-mcp-server skill handles that case. The picture changes when the code has to execute on the user's own computer, whether to read files there, control a desktop application, reach services on localhost or use operating-system APIs. Those are the cases that Anthropic's build-mcpb skill, in the mcp-server-dev plugin, reserves for MCPB, a local MCP server bundled with its runtime.